Rules for the three domains in the claude-cookbooks content moderation evaluation come from two places. For two of the domains, Claude does the compiling on the first run, and the compiled result is then cached in the `evaluation/compiled/` directory. The remaining domain, ad_creatives, relies on rules that were written by hand, and those are stored in the file `data/ad_creatives/rules.golden.json`.